A tabletop-game companion app has Claude keep notes on each campaign's characters and plot. On Monday the notes were saved. On Friday, after a redeploy, Claude found nothing, because the developer's prototype held the files in an in-memory store that started empty.

With the memory tool on Claude Platform, the saved files live entirely in the application, so continuity depends on two things that the developer supplies. The later conversation sends the same `tools` entry, and the handler that runs Claude's file operations serves the same store as before.

```python
tools=[{"type": "memory_20250818", "name": "memory"}]
```

The fix is to send that entry in Friday's request as well and to back the handler with lasting storage, such as files on disk or a database, so that `/memories` leads to Monday's campaign notes. The tool is available on all Claude 4 and later models.